`usage` on the session object is a second home for the cumulative totals of a Claude Managed Agents session. The numbers match those carried by the `session.usage` event: token totals, `list_cost`, `active_seconds` and `server_tool_use` counts. Code that already has the session object in hand can read consumption from this field instead of searching the events list or the stream for a snapshot event.